Sofia asked her agent session to skip a plugin refresh if it would cost the prompt cache. Now her code has to work out whether the refresh happened.

In the TypeScript Agent SDK, the `held` field of the `reloadPlugins()` response tells her, once she passes `holdOnCacheImpact` (Agent SDK v0.3.268 or later). `held: true` means the reload wasn't applied, and the collection fields describe the session as it still is. `held: false` means the check found no cache impact and the reload was applied. An absent `held` means the option wasn't passed, or the Claude Code executable is older than v2.1.268 and applied the reload.

To apply a held reload anyway, she calls the method again without the option:

```typescript
const first = await q.reloadPlugins({ holdOnCacheImpact: true }); // q is the Query
if (first.held === true) {
  await q.reloadPlugins(); // apply anyway
}
```